**Where does the money go when a top-tier Claude lead delegates to an inexpensive assistant model? On paper it looks like savings.**

It goes into the lead's own tokens. In measured comparisons on representative benchmark evals, a strong lead paid roughly an order of magnitude in its own tokens to consume cheap help, so the helper's low price did not lower the total. The useful distinction is addition versus substitution. Addition places a helper alongside a strong lead, and it doesn't pay. Substitution has the cheap model do the work in place of the strong one, and that is how cheap tokens save money in a Claude-powered app. If your aim is lower cost, test the cheaper model as a replacement and check its quality on your own eval.